**Reviewing a teammate's change: they added a model entry to our self-hosted Claude Managed Agents settings and skipped `effort_default`, saying the server will work out the right value. True?**

Don't count on it. If a model entry has no `effort_default`, the model can inherit an earlier model's default effort level. Ask your teammate to set `effort_default` explicitly, and do the same for any model entry that you add.

A typical reason for adding one is a model newer than the server's release when a server on the `anthropic` or `bedrock` provider can't read the provider's model list. During the review, keep in mind that `system.message` events are off by default for a newer model, so check `system_message_supported` before anyone turns them on. The servers need a restart after the change.